**Where do the dollar figures in the hillclimb status table come from?**

Both dollar columns, `$/run` and `spend`, come from `cost_usd`. In the `/claude-api hillclimb` loop for improving a Claude app against an eval, that value has two possible origins, depending on the tooling you have.

When the full report viewer is on disk, it derives `cost_usd`. When it isn't, you compute `cost_usd` yourself from each result row's `model` × `usage`, working row by row with the model and usage recorded there. Either way, the per-round status table fills its two cost columns from that same value.